**Q:** White-label product on Claude Managed Agents. Can we ship with zero Claude branding now and add some later?

**A:** Yes. For partners integrating Claude Managed Agents (currently in beta), Claude branding is optional, so a launch without it is fine. Anthropic's naming rules take effect when your product references Claude. At that point, three forms are allowed:

- "Claude Agent", which is preferred for dropdown menus
- "Claude", within a menu already labeled "Agents"
- "{YourAgentName} Powered by Claude", if you have an existing agent name

The names "Claude Code", "Claude Code Agent", "Claude Cowork", and "Claude Cowork Agent" are not allowed, and neither are Claude Code-branded ASCII art or visuals that mimic Claude Code. Your product should keep its own branding and not appear to be an Anthropic product.